A privacy counsel at a retailer has just received the text of a new law. Before comparing it line by line with company practice, she wants to know what kind of law it is, so that she researches the right things.

The reg-gap-analysis skill in the privacy-legal plugin of Anthropic's claude-for-legal repository handles this while scoping the delta, meaning what is new compared with what the company already complies with. It places the regulation into rough categories, of which there are six:

1. Baseline data-protection / privacy law
2. Sector-specific overlay
3. AI-specific regime
4. Data broker / ad-tech regime
5. Breach-notification regime
6. Cross-border transfer regime

The category is only a first sort, and the specifics are researched afterwards. She starts the skill by naming the regulation or by pasting its text:

```
/privacy-legal:reg-gap-analysis "Colorado Privacy Act"
```